Priya develops a chatbot for a property management firm. Staff keep asking it things like "show average rent per building, but only where occupancy beat last year's figure." Her workaround is a menu of fixed reports, and each new report costs her an afternoon of joining tables by hand.

Text to SQL, the conversion of natural language questions into SQL queries, suits her case in two ways. It enables more intuitive database interfaces inside applications and chatbots, so users ask freely instead of picking from a menu. Large language models can also generate complex SQL involving multiple joins, subqueries and aggregations, the kind that is time-consuming for a person to write. To try this with Claude, Priya can work through the Claude Cookbook guide "Text to SQL with Claude," whose Python code uses the model `claude-sonnet-5-5`.